The founder interview in the launch-your-agent skill, a Claude Code skill for building on Claude Managed Agents, is defined as a mapping exercise rather than a form. Each answer the founder gives locks in one or more decisions about primitives, the configurable building blocks such as the agent, its environment or its memory store. What comes out is a build sheet, made of `build-sheet.json` and a set of human-readable files, which fully determines the configuration.